**What happens when you run the hello command from the sample hello-world Claude Code plugin, and how do you trigger it?**

In the minimal plugin example from the plugin-structure skill of Anthropic's plugin-dev plugin, `commands/hello.md` instructs Claude to print a fixed greeting and to add the current timestamp, which is there to show that the command executed successfully. Once the plugin is installed, you start `claude` and enter `/hello`. The example's sample session reads:

```
$ claude
> /hello
Hello! This is a simple command from the hello-world plugin.

Use this as a starting point for building more complex plugins.

Executed at: 2025-01-15 14:30:22 UTC
```

The greeting text comes from the command file, and the last line carries the timestamp it asks for.